While setting up alert emails for a farm co-op's crop-planning agents, a developer reaches the mail login. The username sits in the YAML file, and he is looking for the line where its password should go.

There is no such line. In self-hosted Claude Managed Agents, `mail.password` is the password for `mail.username`, the SMTP sign-in name. It has no default and is environment only, so it is set as `CMA_MAIL__PASSWORD` instead of in the settings file.

On Docker Compose he adds it to `.env` in single quotes:

```text
CMA_MAIL__PASSWORD='your-password'
```

A single quote inside the password is written as `\'`. The password can't end with a backslash or have one right before a single quote. On Kubernetes, the value goes into the `cma-server-keys` Secret, or the Secret named by `server.secretName` if that is set. He restarts the server afterward.